**Q: I've written plenty of GitHub workflows. For the Claude Code Action external contributor and checklist review examples, I'd guess the job needs `contents: write` and a full-history checkout. Is that so?**

Neither example uses those. In the solutions guide of `anthropics/claude-code-action`, both the external contributor review and the PR review checklist run on `ubuntu-latest` with `contents: read`, `pull-requests: write` and `id-token: write`. Each checks out with `actions/checkout@v6` at `fetch-depth: 1`, then runs `anthropics/claude-code-action@v1` with an API key taken from the `ANTHROPIC_API_KEY` secret. The shared part looks like this, and the two differ in trigger condition, prompt and allowed tools:

```yaml
runs-on: ubuntu-latest
permissions:
  contents: read
  pull-requests: write
  id-token: write
steps:
  - uses: actions/checkout@v6
    with:
      fetch-depth: 1

  - uses: anthropics/claude-code-action@v1
    with:
      anthropic_api_key: ${{ secrets.ANTHROPIC_API_KEY }}
```